A wedding-speech writing service runs one Claude Managed Agents agent with a formal toastmaster persona. Some customers ask for a playful roast, and the developer planned to start every conversation the same way and swap the system prompt later.

That swap is not available. After a session (one stateful interaction with an agent) is created, its model configuration, including the `inference_geo` pin, and its configured `system` field are fixed for its lifetime. A session that needs a different `model`, `system` or `skills` gets them at creation through `agent_with_overrides`. The service therefore asks for the tone first, then creates the session in the Python SDK:

```python
session = client.beta.sessions.create(
    agent={
        "type": "agent_with_overrides",
        "id": agent.id,
        "system": "Write warm, playful roast-style wedding speeches.",
    },
    environment_id=environment_id,
)
```

Omitted fields are inherited from the agent. A supplied value replaces the agent's value in full, so a `model` override that omits `inference_geo` clears the agent's pin.